`DISABLE_COMPACT` set to `1` disables all compaction in Claude Code. That includes the manual `/compact` command and the summarize options in the rewind menu. It is broader than the similarly named `DISABLE_AUTO_COMPACT`, which turns off automatic and idle compaction but keeps manual `/compact` available.

```bash
export DISABLE_COMPACT=1
claude
```